**Q: Ugh, I found another laptop right after Claude finished my comparison doc. I assume I have to rerun the whole thing?**

No rerun is needed. Claude in Chrome can add a newly found product to the existing comparison Google Doc and update the comparison without starting over. Continue the same conversation and ask, for example: "I just found one more laptop option. Can you add it to the doc and update the comparison?" This lets you expand the comparison as more candidates turn up, with the products you already compared staying in the same doc alongside the new one.